The seo-ai-visibility skill in Anthropic's small-business plugin includes a catalog refresh, a bulk rewrite of a store's product listings, that connects directly to Shopify and Wix. For a store on neither platform, Claude is told to ask for the product export as a CSV file, noting that most platforms have one. Claude then returns a corrected file for import, with the titles, descriptions, alt text and SEO fields rewritten.